A 32% gain is a headline result in Anthropic's case study "Frontier intelligence a trading firm can trust." It was measured on the harder agentic coding evaluation that Jane Street created internally once models had outgrown its previous tests. The baseline was the score of Claude Fable 5, and the model that improved on it by that margin was Claude Fable 5.1.